A small studio is moving its game localization agent from a hand-written Messages API loop to Managed Agents. The agent fetches a string, looks up the glossary, and decides from the result whether more context is needed. The migration checklist has an open item: find where to enable reasoning between those lookups in the new setup.

That item needs no work. Reasoning between tool calls is called interleaved thinking, and in Managed Agents it is always on. It belongs to adaptive thinking, and Managed Agents sets adaptive thinking itself, so the studio does not have to enable it. The two products differ slightly here. On the Messages API, interleaved thinking is on by default as part of adaptive thinking, while in Managed Agents it is always on. After the move, the localization agent can still reason about a glossary result before making its next call.